**Importing Batch API types in C#**

Four thousand old postcards have been transcribed for a local history archive, and each needs a short catalog description from Claude. The archive's C# developer has decided to submit them as a group through the Batch API. By analogy with the Files API namespace, `Anthropic.Models.Files`, she expected a batch namespace directly under `Anthropic.Models`, and her guess did not compile.

In the Anthropic C# SDK, the Batch API types are nested under the messages namespace:

```csharp
using Anthropic.Models.Messages.Batches;
```

A C# `using` directive does not pull in nested namespaces, so an existing `using Anthropic.Models.Messages;` line does not bring the batch types into scope. The postcard job adds the longer line for batch types and keeps the shorter one wherever it uses non-beta message types such as `TextBlock`.